During a busy launch day, a recruiting firm's job-description writer shows live text that stops short, and then the full reply snaps into place. The developer suspects her own code is dropping pieces and starts adding retries.

The behavior is within what Claude Managed Agents guarantees for event deltas (beta, header `managed-agents-2026-04-01`). Concatenating a preview's deltas in arrival order, keyed by `(event_id, index)`, gives a prefix of `content[index].text` in the buffered event. A prefix is the opening portion of the text. It is not necessarily the whole text, because deltas might be shed under load.

Her check should test for a prefix, never for equality. In Python, with the buffered `agent.message` parsed as `message`:

```python
final = message["content"][index]["text"]
assert final.startswith(previews[(message["id"], index)])
```

The text to display and keep is the buffered message's content.